Version 1.72.0 is the minimum Anthropic Go SDK release for a Claude Managed Agents permission policy under which tool calls can wait for the developer's approval. That policy is called `auto`. It is chosen when the agent is created, as a default of the agent toolset, by nesting three types: the default config, the policy union, and an empty policy struct under `OfAuto`.

```go
policy := anthropic.BetaManagedAgentsAgentToolsetDefaultConfigParamsPermissionPolicyUnion{
    OfAuto: &anthropic.BetaManagedAgentsAutoPolicyParam{},
}
toolset := &anthropic.BetaManagedAgentsAgentToolset20260401Params{
    DefaultConfig: anthropic.BetaManagedAgentsAgentToolsetDefaultConfigParams{
        PermissionPolicy: policy,
    },
}
```